**Do and don't: working from the Claude Console's User profiles page**

These rules are for operations staff at a company whose app uses Claude Platform OAuth linked billing, a beta feature in which customers link their Claude organization and pay for requests. The page lists one user profile per customer.

**Do** treat the list as a 28-day summary of **Requests**, **Tokens** and **Your spend**. Open a single profile to switch among the last 7, 28 and 90 days.

**Don't** use it as a live monitor. Updates arrive about hourly, and a few hours can pass before a request is counted.

**Do** budget from **Your spend** as your company's own cost for that profile's requests, remembering that the figure comes before any credits Anthropic applies.

**Don't** report a bug when token counts climb beside a flat **Your spend**. Requests paid by the customer count toward **Requests** and **Tokens** only.

**Don't** quote a customer their costs from this screen. Their payments and their rates aren't shown on it.

**Do** send a customer who wants a ceiling to their own spend caps, which are what stops usage at a set amount.

**Don't** build an alarm that cuts a customer off when these figures cross a threshold of your choosing.

**Do** assign link questions to a member with the Admin role. Nobody else sees the **Linked**, **Unlinked** and **Not linked** statuses or the **Unlink** action. For that member, **Linked** confirms an active connection, meaning the record that ties the customer's organization to the profile.

**Don't** conclude that a customer is unlinked because a colleague's view has no status. Check that colleague's role first.